To tell who ran a Claude Cowork or Claude Code session and when, a compliance team can read the verified user ID, the verified user's email address, and the timestamps in the session record. The record also holds the organization ID, plus IDs for the session and for each message. Anthropic groups these items under the name session metadata in Claude's Compliance API.